A robotics company writes its fleet-control backend in Rust. An engineer wants Claude to query battery levels and robot positions by calling functions, with live output on the operator console. He saw a Python colleague do this with one helper call and searches the Rust SDK for the same thing, finding nothing.

The colleague was using the tool runner, a beta SDK helper that runs tools when Claude calls them, handles the request/response cycle and can stream each turn. The Claude Rust SDK does not have a tool runner, in streaming form or any other.

Rust developers use the manual tool-use loop instead. The engineer's own code takes on the work the runner would otherwise automate: handling Claude's tool calls, running the functions, returning the tool results and managing the conversation state between requests.